While an MCP server is handling a client's request, it may find that it needs something from the user, such as contact information. The 2026-07-28 Model Context Protocol specification permits the server to ask at that point, though it does not require it. The server sends an `InputRequiredResult` and places its question inside, as a request whose method is `elicitation/create`:

```json
{
  "method": "elicitation/create",
  "params": {
    "mode": "form",
    "message": "Please provide your contact information",
    "requestedSchema": {
      "type": "object",
      "properties": { "email": { "type": "string", "format": "email" } },
      "required": ["email"]
    }
  }
}
```